**Marking a condition active or inactive in FHIR**

To show in FHIR whether a condition found in a clinical note is ongoing or in the past, an export fills `Condition.clinicalStatus`. The value `active` is written for a finding labeled `current`, and `inactive` is written for a finding labeled `historical`. Both labels come from `temporality`, the assertion axis that records a finding's timing. This pairing is part of the optional FHIR export in the clinical-note-extract skill, found in the anthropics/healthcare repository.